**Q: I've blocked out tomorrow to deploy an MCP tunnel. What should be ready so I don't stall halfway?**

Line up five things for an MCP tunnel on Claude Platform (research preview). You need a place to run the stack, either a Kubernetes cluster or a VM that has Docker and Docker Compose. At least one MCP server should already be running in your private network. Decide how the stack authenticates to the Tunnels API: programmatic access (recommended) or manual credentials. Confirm outbound connectivity to `api.anthropic.com`, the tunnel edge and your MCP servers. Finally, you need the tunnel itself, made in the Claude Console or through the API. If you install the Helm chart, its setup hook can create the tunnel during installation.